**After Claude switched me off Fable for one flagged message, I figured the next message would return to Fable automatically. It didn't, and when I picked Fable again it switched right back. What's going on?**

Both behaviors are expected with Claude Fable 5.2, Fable 5.1, and Fable 5. After an automatic switch, the model picker stays on the fallback model, the one that answered your blocked request, for the rest of the conversation. You can choose a Fable model again from the picker at any time.

The second switch likely happened because your original request is still part of the conversation, so the same Fable safeguards may cause another fallback. Editing your previous message before retrying often helps.